**Q: If I delete a chat in Claude on our Enterprise plan, it's erased from Anthropic completely, right?**

Don't assume that. On both Team and Enterprise plans you are able to delete your chats, and what deletion does is remove them from your visible conversation history in the product. Separately from that history, Anthropic also retains data in its backend systems, and that retention is described in its own guidance.

So treat chat deletion as the way to clear a conversation from the history that you see in Claude, and treat backend retention as a different question. Since your organization is on the Enterprise plan, it has one more control available: Enterprise customers can set custom retention timelines for their organization's data.